**A tool-runner message with zero token usage (Anthropic TypeScript SDK)**

A message from `anthropic.beta.messages.toolRunner()` that reports 0 for top-level `usage.input_tokens` and `usage.output_tokens` and has `stop_reason: 'compaction'` does not mean compacting cost nothing: look in `usage.iterations` for the cost. Its first content block holds a conversation summary in `content`. The runner yields it through the normal loop without using up one of the `max_iterations`. This message is the compaction response, produced when you call `compactBeforeNextTurn()` with the `compact-2026-09-04` beta enabled.